**The one-directory-per-agent layout for `ant apply`**

`ant apply`, the Anthropic CLI command that syncs Managed Agents resource files, supports giving each agent its own directory:

```
agents/<agent-name>/agent.md
agents/<agent-name>/environment.yaml
agents/<agent-name>/vault.yaml              # contains type: vault
agents/<agent-name>/deployment-<name>.yaml
```

The environment, vault and deployment files sit beside `agent.md`. A file whose name is only its kind takes the name of the directory. The vault file must include `type: vault`.